**Should I keep the Anthropic SDK on latest if I call older Claude models on Bedrock?**

*My habit is to let every build pull the newest dependencies. We use Claude models numbered 4.6 and below on Amazon Bedrock. Any reason to make an exception?*

Yes. Keep the Anthropic SDK on the version you use today, and pin that version wherever you install it so that a later install doesn't upgrade it. The latest SDK sends API version `2026-10-21` by default. Claude models numbered 4.6 or lower on the `bedrock-runtime` endpoint don't support that version on Bedrock and can respond with a 400 error. For a fresh install, choose the last major version before `2026-10-21`. In Python, that is:

```bash
pip install -U "anthropic[bedrock]<2"
```